**I tested AI on last quarter's numbers and it matched mine. So I can stop checking it now?**

No. Validation builds confidence, but the responsibility stays with you. Claude Academy's Claude 101 course describes three things that continue when you apply a tested approach to new data. You check that the numbers make sense given what you know about your work. You take accountability for the final report. And you stay transparent about the AI's role in the analysis. The difference after testing is that you're working from validated confidence instead of guesswork, with notes on what information your prompts need to include.